**A managed hook on an SSH remote machine is not tamper-proof**

A plugin hook copied into Claude Code managed settings on the remote machine of a Claude Desktop SSH session can block actions, but it can be bypassed. The hook runs under each user's own login. A user can therefore get around it, and so can Claude wherever it's allowed to change that user's files. A limit that users can't lift has to come from the machine's own accounts and permissions.